Months after an Anthropic research survey, a nurse named Oluchi wants to know how long her answers are kept and how to make a request about them. She searches the interview privacy terms for a retention period and finds none.

That is because the Supplemental Anthropic Interviewer Privacy Policy, which covers Anthropic research studies, surveys, and interviews, points to the main Anthropic Privacy Policy for these topics. The corresponding sections there explain her rights and how to exercise them, how long personal data is retained, international data transfers, and how to contact Anthropic, including its Data Protection Officer. Oluchi should read those sections for the details, and when she is ready to exercise her rights, she can submit a request to Anthropic by email.